**Q: Two errors from the Daily brief quickstart: `mcp_egress_blocked_error` right as a run starts, and `400 invalid value for string field amount`. What broke?**

These are separate problems in the quickstart's Claude Managed Agents resource files.

`mcp_egress_blocked_error` at the start of a run means that `environment.yaml`, the file defining the agent's sandbox environment, has lost this setting:

```yaml
allow_mcp_servers: true
```

Restore the line. The agent reads GitHub through an MCP server.

`400 invalid value for string field amount` concerns the budget, the spending cap on each run. The amount must be a quoted string, and it is expressed in cents. The quickstart's budget of $5 per run is therefore written as `"500"`, with the quotation marks.